Reading one network rule of a Claude Tag Bundle from a shell takes a single curl command against `api.anthropic.com`, with the two identifiers in the URL and three headers for the version, the beta value and the API key:

```bash
curl https://api.anthropic.com/v1/organizations/claude_tag/bundles/$BUNDLE_ID/domains/$DOMAIN_ID \
    -H 'anthropic-version: 2026-10-21' \
    -H 'anthropic-beta: experimental-claude-tag-2026-10-21' \
    -H "Authorization: Bearer $ANTHROPIC_API_KEY"
```

The rule it fetches is a Bundle Domain, and the command calls the Claude API's beta Get Bundle Domain endpoint.